**Which models honor `output-300k-2026-03-24`?**

*Full list, please. I'm writing an allowlist.*

Nine Claude models support this beta header, which lifts the output limit to 300k tokens on the Message Batches API. Grouped by family:

- Opus: Claude Opus 5.5, Claude Opus 5, Claude Opus 4.8, Claude Opus 4.7, Claude Opus 4.6
- Sonnet: Claude Sonnet 5.5, Claude Sonnet 5, Claude Sonnet 4.6
- Haiku: Claude Haiku 5.5

Your allowlist should also check the route, because the 300k figure applies to batch requests and is still in beta. On the synchronous Messages API, Claude Opus 5.5 and Claude Haiku 5.5 have a maximum output of 128K tokens.